**Q: So the Zoom plugin's Form Completion Assistant guide names four headline metrics for co-browsing help. Have I got that right, and are its numbers measured results?**

Four is right: form abandonment rate, time to complete, error rate per form, and customer satisfaction (CSAT and NPS). The use case, from the partner-built Zoom plugin in Anthropic's knowledge-work-plugins repository, compares the first three with and without assistance. It shows abandonment at 35% before assistance and 8% with it, average completion time at 15 minutes and 8 minutes, and errors per form at 3.2 and 0.8. For satisfaction it lists a CSAT score of 4.7/5 and an NPS of +68. These figures are illustrative, since the use case never says where they came from.